One feature that Aisha leads touches four codebases: server, web, mobile and desktop. Her first instinct was to attach all four so that Claude would never miss anything, but then even a small server fix would begin by cloning everything.

Claude Code Projects (public beta) clones every project repository into each cloud thread, the cloud session that runs a task. For work spread over many repositories, the recommended setup is to add only the one or two that nearly every task touches and to name the others in the project instructions, the text sent to each new thread.

Aisha adds the server repository, then opens **Project settings > General > Project instructions** and lists where the web, mobile and desktop code lives. Cloud threads start small and pull in another repository only for the tasks that need it.